# Troubleshooting: reaching and signing in to the Claude Science desktop app

These entries cover the standalone Claude Science desktop app, which has closed. Access ended on December 16, 2026 (January 8, 2027 for Enterprise), and Claude Science is now in Claude.

**"I can't find the web address for the app."**
There isn't one. The app is a local application, so no public URL exists. Launch it from the Start menu on Windows, from Applications or the Dock on macOS, or with the `claude-science` command on Linux. With the Linux version already installed, run:

```bash
claude-science serve
```

The first run prints a local URL at once and keeps building its starter Python and R environments. Linux uses a browser tab and Windows uses its own window. A Mac uses a browser tab until an update switches it to a window.

**"I don't have an API key."**
None is needed, since sign-in uses your Claude account. If the app is in its own window on Windows or a Mac, click **Sign in on the web**, then **Continue**. Your default browser opens claude.ai, and after you approve there, the app carries on in its window.

**"I approved the sign-in, but the app is stuck."**
One cause is a remote Linux server, where the sign-in link reaches your browser through an SSH tunnel and the sign-in may not be able to return through it. In a browser tab or in the Windows app, switch to a code:

1. On the Claude Science sign-in screen, select **Paste code instead**, then **Open on web**.
2. Approve access and copy the entire code from the page.
3. Paste it into Claude Science, and select **Continue** if nothing happens automatically.